**Deleting and re-adding a server changes nothing**

Tomás, a data engineer on a Windows laptop, notices that `ssh.log` still shows `[SSH2Connection] Connected to` for his analytics server, which means that Claude Desktop's built-in SSH client made the connection. He wants the OpenSSH client, so he edits the saved connection, then removes it and adds it again at the same address. The log line doesn't change.

Neither step can work. Claude Desktop users on Windows can't move the host of an SSH remote session to the OpenSSH client by editing its saved connection or by recreating it at the same address. The move is made with a setting: on a device with a usable OpenSSH client, `sshTransport` is set to `system-openssh`. After one connection succeeds that way, earlier use doesn't hold any host on the built-in client.